**Which terms govern Enterprise Data Controls**

Enterprise Data Controls on Claude Platform is covered by the Enterprise Frontier Safeguards (EFS) terms and has none of its own. The one set, presented in the Verification Portal after the application is approved, applies to both offerings, so a company accepts it whether it wants EFS (in beta) or Enterprise Data Controls. At that step the company also confirms the program requirements. It can't withdraw the acceptance on its own afterward.